Getting a Go client for Claude Platform on AWS (beta) running takes three steps with the Anthropic Go SDK. First, import the SDK's `aws` package under an alias, because `github.com/aws/aws-sdk-go-v2/aws` would otherwise clash with it. Second, identify the workspace, either in the config's `WorkspaceID` field or through `ANTHROPIC_AWS_WORKSPACE_ID`. Third, pass a context and the `anthropicaws.ClientConfig` value to the constructor, `anthropicaws.NewClient(ctx, cfg)`.

```go
import (
	anthropicaws "github.com/anthropics/anthropic-sdk-go/v2/aws"
	"github.com/aws/aws-sdk-go-v2/aws"
)
```